Demos aside, where does Anthropic cover what it takes to get a Claude agent running inside a financial firm?

The on-demand webinar "Claude for Financial Services: Putting agents to work" addresses this directly. One of its stated topics is what it takes to stand up an agent in a financial services environment, and it lists access, controls and oversight under that heading. The session also covers deployment patterns. Anthropic says these are the patterns it has seen get a first agent into daily use fast, so that claim about speed rests on Anthropic's own observation.